**Does fetching another page reset the cursor's clock?**

*I throttle a slow crawl of Claude Code transcripts through the Compliance API. Each new `next_page` value is fresh, so I assumed I could take days.*

You can't. On the local session messages endpoint, available to Claude Enterprise organizations, the deadline runs from the first page of the walk: all of that walk's cursors expire 24 hours after it, including ones issued later. Send an expired one and you get 400 Bad Request, with a message telling you to begin again without the `page` parameter.

Expect the second pass to follow the retention boundary as it stands at restart, which may differ from what your first pass saw, since retention applies to each captured call individually. Schedule each session's walk to finish inside a day.